**Two JWTs in one Okta token request**

One JWT travels to Okta and a different one comes back. For Claude API Workload Identity Federation, the workload proves its identity by signing an RFC 7523 JWT with the Okta app's private key and sending it as `client_assertion`. The JWT meant for the Anthropic SDK is the one Okta returns in `access_token`. In this Python function, `build_signed_client_assertion()` is a helper that the developer writes to produce the first JWT.

```python
import os
import httpx2


def fetch_okta_token() -> str:
    response = httpx2.post(
        f"{os.environ['OKTA_ISSUER']}/v1/token",
        data={
            "grant_type": "client_credentials",
            "scope": "anthropic.access",
            "client_assertion_type": "urn:ietf:params:oauth:client-assertion-type:jwt-bearer",
            "client_assertion": build_signed_client_assertion(),
        },
    )
    response.raise_for_status()
    return response.json()["access_token"]
```

The `scope` value must be one granted to the app; `anthropic.access` is an example name.